**A run's displayed status may be wrong once the agent's turn is cut short**

"Running" can be misleading after you stop an agent's turn in Claude Managed Agents (beta). Each workflow run, a background execution of a program the agent wrote, might carry on or pause, and a paused one might still appear as running. None has ended because of the stop, and `workflow_run.status_ended` still arrives whenever one does end. This applies to the event aimed at the primary thread, by its ID or by omitting `session_thread_id` (`sessionThreadId` in Java, `sessionThreadID` in PHP, `SessionThreadID` in C# and Go): `user.interrupt`.